`allowed-tools`, the frontmatter field that restricts or specifies the tools a Claude Code slash command can use, has the type string or array of strings. That gives three ways to write it: one tool by name, several tools separated by commas, or a YAML array with one item per line.

```yaml
allowed-tools: Read
```

```yaml
allowed-tools: Read, Write, Edit
```

```yaml
allowed-tools:
  - Read
  - Write
  - Bash(git:*)
```